contenta-image-processing is a component included in the Contenta Converter plugin in the Claude marketplace. It performs four operations on images: it converts, resizes, watermarks and tags them. To do so it uses the Contenta Converter CLI (command-line interface), whose command is `contenta`. The plugin's listing shows it under "What's included", next to Contenta Converter itself.